On her second week at a logistics company, Priya is asked to add a step to the shipment process. The codebase is large, she did not write any of it, and she cannot tell which functions call which or where the layers of the application begin and end.

The Feature Dev plugin, available in the Claude marketplace, includes an agent for this situation called code-explorer. It traces execution paths, meaning the routes a running program takes through the code, and it maps architecture layers. Its purpose is to understand the patterns the project already uses. Codebase exploration is the second of Feature Dev's seven phases, placed before design and implementation so the new work starts from knowledge of the old. Priya would run, for example:

```
/feature-dev Add a new step to the shipment process
```